**Questions from developers who just pointed the OpenAI SDK at Claude**

The answers below concern the OpenAI SDK compatibility layer, which accepts OpenAI-style chat completion requests at `https://api.anthropic.com/v1/` and serves them with Claude models. It is intended mainly for testing and comparing model capabilities.

*Can I score confidence from log probabilities?*
No. The response field `logprobs` never carries data in this layer, and the request fields `logprobs` and `top_logprobs` are ignored.

*My reproducibility check compares `system_fingerprint` between runs. Will it work?*
It will have nothing to compare, because `system_fingerprint` is always empty. The same goes for `service_tier` in the response.

*Which parts of a choice can I depend on?*
Five fields are fully supported: `choices[].index`, `choices[].finish_reason`, `choices[].message.role`, `choices[].message.content` and `choices[].message.tool_calls`. Two are permanently empty: `choices[].message.refusal` and `choices[].message.audio`. A check that waits for `refusal` to be filled will therefore never fire.

*I chart server time from `openai-processing-ms`. Where did it go?*
The Claude API does not return that header, and it does not return `openai-version` either. Time the call in your own code if you need a latency figure, and drop any check that requires a version header.

*Does my error parser need rewriting?*
That depends on what it reads. Errors keep a format consistent with the OpenAI API, so code that handles the shape of an error carries over. The detailed message text is not equivalent to OpenAI's. Write those messages to logs and read them while debugging, but do not let program logic branch on their wording.